The pairing of `strict: true` on a tool with `tool_choice` `{"type": "any"}` applies only to Claude models that support forced tool use, such as Claude Fable 5 and Claude Opus 5. In the Claude API, `any` requires at least one tool call, and `strict: true` keeps a tool's arguments schema-valid when `stop_reason` is `tool_use`. Claude Fable 5.1 and 5.2, Mythos 5.1 and 5.2, Opus 5.5 and 5.6, and Sonnet 5.5 and 5.6 reject `any` with a 400. For them, `strict: true` is combined with `{"type": "auto"}`.